Sprint planning at a map-tile rendering startup includes a ticket reading "install the ready-made process that picks up the Claude agent's jobs on our machines." The startup reaches Claude through Claude Models on Google Cloud (Anthropic managed).

That ticket needs rewriting. The process is an environment worker, which serves the queue of a self-hosted sandbox in Claude Managed Agents (beta) and runs tool calls locally. On this platform you write the worker yourself instead of running a prebuilt one, and it calls the Environments Work endpoints directly. The work breaks down as follows:

1. Authenticate with Google Cloud credentials; environment keys from the Claude Console don't work there.
2. Grant the worker's identity `roles/claude.user` on the project.
3. Give the worker the environment ID and a worker ID no other worker uses, sent in the `Anthropic-Worker-ID` header on each poll.
4. Keep its credentials out of reach of tool calls.